**Checking on something repeatedly during a Claude Code session**

Suppose a deploy is rolling out, a slow build is still going, or a PR needs watching, and you don't want to retype the same question every few minutes. Claude Code can repeat the prompt for you at intervals while you stay in the session, and it can also hold a single reminder for later on. The feature for this is called session-scoped scheduled tasks, and it is reached through `/loop` and the cron scheduling tools.